Overnight, Chen's batch script stopped halfway with an unhandled exception. He was surprised, because his loop already ignores result messages flagged as errors. The run had asked an agent for data in a fixed shape, and the agent never produced a matching answer.

The cause is how a single-shot `query()` call behaves in the Claude Agent SDK. It first yields the error result, for example `error_max_structured_output_retries` when structured outputs could not be validated against the JSON Schema within the retry limit. After that it throws in TypeScript or raises in Python. Skipping the error message inside the loop doesn't stop the exception, so the loop itself needs `try`/`catch` or `try`/`except`. In Chen's Python script, where `schema` is his JSON Schema:

```python
try:
    async for message in query(
        prompt="Research Anthropic and provide key company information",
        options=ClaudeAgentOptions(
            output_format={"type": "json_schema", "schema": schema}
        ),
    ):
        ...
except Exception as error:
    print(f"Session ended with an error: {error}")
```